Cloud Audit Logs and AWS CloudTrail are the cloud provider logs for auditing requests to the Skills API, which manages Agent Skills. On Claude Models on Google Cloud (Anthropic managed), turn on Data Access logs in Cloud Audit Logs. On Claude Platform on AWS, turn on CloudTrail data events. The Google Cloud logs can miss actions taken in the Claude Console, and covering those actions requires turning on the Compliance API and using its Activity Feed.